**Whose Notion login does Claude Tag use?**

*If I'm the admin who sets up Notion for Claude Tag, does Claude act as me? Or does it borrow the login of whoever is asking?*

Neither. The Claude Tag Notion connector connects with Claude's own credential, not a person's. That credential is the secret of an internal integration that you create in Notion, and you enter it in the connect form field labeled "Claude's integration secret". Claude's reach in Notion follows what has been shared with that integration, and a page or database that hasn't been shared with it stays unreachable.